# Code review: a counter pane in a Claude Code mod

This JavaScript change moves the counter of the `hello-tabs` mod into `$.state`, Claude Code's reactive per-session state for mods. The pane has two tabs, and the active one is tracked in a module variable named `tab`. The submitted excerpts:

```javascript
import { atom, read, update } from 'claude-code'

const NAME = 'hello-tabs'
let count = atom({ plugin: NAME, key: 'count' }, 0)

// in the ui.render hook
await update($, count, (value) => value + 1)
const n = await read($, count)
```

The change also removes every redraw request from the module.

**The helpers are the right ones.** `atom` names the value and its default, `read` fetches it, and `update` writes it. They wrap `$.state.get` and `$.state.set`, so direct calls aren't needed.

**Fix the `atom` line.** `claude plugin validate` reads `plugin` and `key` from the code itself, so both must be string literals and `NAME` has to go. Declaring the atom with `let` fails validation with `takes a source the scan can read`.

```javascript
const count = atom({ plugin: 'hello-tabs', key: 'count' }, 0)
```

**Move the write out of the render hook.** A `ui.render` hook may read state but can't write it. Writes belong in `onPress`, `onSubmit`, or a hook for a different event:

```javascript
Button({
  key: 'more',
  label: 'Add one',
  onPress: () => update($, count, (value) => value + 1),
})
```

**Restore the redraw for the tab buttons.** Dropping it from the counter button is correct, since writing `count` redraws the pane that read it. `tab` is still a plain variable, though, and Claude Code can't detect when it changes. Those buttons still need the mod's `redraw` function, which calls `$.ui.invalidate('ui.render')`.